**Out of curiosity, why did MCP go with JSON Schema 2020-12 as its default when draft-07 was also in use?**

SEP-1613, the Model Context Protocol (MCP) proposal created on 2025-10-06, gave four reasons. The first was ecosystem alignment: the Python SDK, via Pydantic, and the Go SDK preferred or used 2020-12. The second was modern features, namely better validation capabilities and composition support. Third, multiple maintainers and community members in the PR #655 discussion advocated for 2020-12 over draft-07. Finally, 2020-12 was the stable version as of 2025.

The choice set only the default for schemas embedded in MCP messages, and a schema could still declare another version in its `$schema` field. SEP-1613 is a historical record, so present requirements come from the current MCP specification.